The launch-your-agent skill, Anthropic's Claude Code skill for building Claude Managed Agents, captures model and budget posture during interview question 8. Its default is the newest Opus-class model, putting quality first because runs still cost cents. It drops to a Sonnet-class model only if the founder explicitly wants cheaper or faster runs, and it uses `speed: fast` only if the founder asks about latency.